# Decision guide: what happens to a Claude Code write that involves a symlink

Whenever a requested path passes through a link, Claude Code's permission check considers both the path Claude requested and the file that path resolves to. Links here means symbolic links on macOS, Linux, and Windows, plus directory junctions on Windows. For writes, work through these questions in order.

**1. Is the path being edited or written itself a symlink, with the Edit or Write tool doing the work?**
Both tools refuse the write and point Claude to the link's target.

**2. Does the write go through a link some other way?**
Two routes remain open: a directory on the way to the file is a symlink, or a Bash or PowerShell command does the writing. For these, the result depends on where the resolved file sits relative to your working directories and to Claude Code's protected paths, which have their own outcome for each permission mode.

**3. Where does it resolve?**

| Situation | Result |
| :- | :- |
| Requested path is inside the working directories and the resolved file isn't, in `acceptEdits` mode | The write isn't auto-approved. |
| Same situation in auto mode, where a classifier reviews actions instead of you | You get a prompt that names the resolved path, and the classifier doesn't decide, unless an allow rule approves the write. |
| Resolved file is a protected path that the requested path doesn't name | The protected-path outcome for the current mode applies, with one change: where that outcome sends the write to the classifier, you are prompted. |